**Questions and Answers on the Claude Code Action Security Policy**

*Which project does the policy cover, and who is responsible for it?*
The policy is the SECURITY.md file of anthropics/claude-code-action on GitHub. That repository holds Claude Code Action, a general-purpose Claude Code action that works on GitHub pull requests and issues. Under the heading "Reporting Security Issues," the file states that Anthropic maintains the repository.

*What priority does Anthropic say it gives to security?*
According to the policy, Anthropic's top priority is the security of its systems and of user data.

*How does Anthropic regard outside security researchers?*
The policy says, "We appreciate the work of security researchers acting in good faith in identifying and reporting potential vulnerabilities." Good faith is the quality that this sentence attaches to the researchers whose work Anthropic appreciates.

*Does the policy spell out the bug bounty rules?*
SECURITY.md does not list them itself. Its "Anthropic Bug Bounty" heading is followed by one sentence, which says that Anthropic's Bug Bounty Program Guidelines are defined on its HackerOne program page. A researcher who wants to read those guidelines goes to hackerone.com/anthropic.